Claude's classifiers are Anthropic's real-time safeguards. They screen individual requests to assess whether a request might cause harm, and they are what protects customers who rely on Anthropic's legacy zero data retention (ZDR). Anthropic points to a limit of screening one request at a time: sophisticated attacks generally occur across multiple queries, and any single request might look harmless when it is viewed in isolation.